Renaming a Java class is unnecessary when its automatic tool name reads badly. The Anthropic Java SDK would turn `S3Upload` into `s3upload`, and a developer may prefer that Claude see `upload_to_s3`. An annotation on the class provides the replacement, and the SDK uses its value as written, with no case conversion applied. That annotation is `@JsonTypeName`.

```java
@JsonTypeName("upload_to_s3")
static class S3Upload {
    public String fileName;
}
```